An automation engineer at a travel company is planning a Java agent. It should run on a stronger model, have a dial for how hard the model works, survive long conversations, and operate a computer. His project depends on Anthropic Java SDK 2.11.0, and he is unsure whether that is recent enough.

It is one release short. Anthropic Java SDK 2.12.0, published on 2026-01-29, added support for Claude Opus 4.5 together with Effort, advanced tool use features, Autocompaction and Computer Use v5. All five arrived in the same release, so a single upgrade to 2.12.0 brings them into his project. He should also note that 2.12.0 migrated sending the message format to `output_config` rather than `output_format`, which matters if his agent already used the structured outputs beta from 2.11.0.